The settings panel of a language-exchange app lets admins pick which Claude model runs its agent, and that agent signs in to outside tools as each learner. The developer wants the dropdown to list only models that work with stored per-user logins.

Those logins are vaults in Claude Managed Agents, a beta feature under the header `managed-agents-2026-04-01`. A vault holds one end user's credentials and is referenced by ID at session creation. Twenty models are supported:

- **Fable:** `claude-fable-5-2`, `claude-fable-5-1`, `claude-fable-5`
- **Mythos:** `claude-mythos-5-2`, `claude-mythos-5-1`, `claude-mythos-5`, `claude-mythos-preview`
- **Opus:** `claude-opus-5-6`, `claude-opus-5-5`, `claude-opus-5`, `claude-opus-4-8`, `claude-opus-4-7`, `claude-opus-4-6`, `claude-opus-4-5-20251101`
- **Sonnet:** `claude-sonnet-5-6`, `claude-sonnet-5-5`, `claude-sonnet-5`, `claude-sonnet-4-6`
- **Haiku:** `claude-haiku-5-5`, `claude-haiku-4-5-20251001`

Two of the IDs carry a date suffix, `claude-opus-4-5-20251101` and `claude-haiku-4-5-20251001`, and the dropdown should use them in full.